Victor Hunt, CEO of Zingage, described a lesson from building home care agents on Claude in Anthropic's case study. "When the underlying reasoning is strong, the weakest link quickly becomes the instructions you give it," Hunt said. He added: "That pushed us to get much more rigorous about how we document workflows and edge cases, which ultimately made the whole system better."